**Q: Claude Tag says `injection failed`, HTTP 502, whenever it calls AWS through the role we connected under Federated agent access. Is this an Anthropic outage?**

Check CloudTrail first. If it shows an `AssumeRoleWithWebIdentity` event for that role with an error code, AWS Security Token Service (STS) refused to issue credentials for Claude's identity token. That means the trust relationship between your role and Anthropic's issuer isn't set up correctly, and the error code on the event tells you what to inspect.

Sometimes the reason Claude reports says that the sign-in was refused, yet CloudTrail has no event. In that case, check the settings behind both common codes: `InvalidIdentityToken` (the IAM OIDC identity provider) and `AccessDenied` (the role's trust policy).